**Session seems stuck since my Java client came back online. Stream is open, dedupe works, but the Claude Managed Agents agent isn't moving. What did I miss?**

Check the history for a paused tool call that was never answered. A call whose evaluated permission is `ask` waits for your allow or deny decision, and reconnecting doesn't remove that duty. Any `ask` in the past events with no confirmation and no result still needs an answer, even though your dedupe set has already marked its id as seen. Reply the same way the normal streaming loop does, with the call's id:

```java
client.beta().sessions().events().send(session.id(), EventSendParams.builder()
    .addEvent(BetaManagedAgentsUserToolConfirmationEventParams.builder()
        .toolUseId(toolUseId)
        .result(BetaManagedAgentsUserToolConfirmationEventParams.Result.ALLOW)
        .build())
    .build());
```

Use `Result.DENY` to refuse, and deny when running unattended.